**Approving a command is not approving the sandbox state**

A reviewer reads a shell command that runs a cleanup file, takes a few minutes, and allows it. In Claude Managed Agents with async tools, other calls may have edited that file, changed the working directory or set different shell variables during those minutes. What the reviewer agreed to was only the call's input. Order is open as well: if two calls are pending and the later one is allowed first, it can begin while the earlier one remains unanswered. Both points limit what a `user.tool_confirmation` event guarantees.